Each time a tutoring agency signs on a new scheduling vendor, someone has to give Claude that vendor's login by hand. The agency's developer wants one HTTP call to do it.

On a Claude Enterprise organization, the beta Claude Tag API adds a credential to a Bundle with `POST https://api.anthropic.com/v1/organizations/claude_tag/bundles/{bundle_id}/credentials`, sent with an Enterprise Admin API key and the Claude Tag API headers. The body needs `display_name`, `allowed_hosts` and `auth`; `path_prefixes` is optional.

```json
{
  "display_name": "Scheduling vendor",
  "allowed_hosts": ["api.scheduler.example.com"],
  "auth": {
    "type": "basic",
    "username": "YOUR_USERNAME",
    "password": "YOUR_PASSWORD"
  }
}
```

The response is the new credential. Should the API refuse any one field, it stores nothing, so the developer fixes that field and sends the whole request again.